A consultant who builds chatbots for several restaurant chains switches between clients with named profiles in `ant`, the Claude API's command-line tool. For one client she set a gateway address and a key header in environment variables. Once she selects a profile, those settings appear to have no effect.

This is how `--profile`, the flag that chooses a named profile for a command, behaves. Requests made with it disregard `ANTHROPIC_BASE_URL`. They also disregard any `Authorization` or `X-Api-Key` line in `ANTHROPIC_CUSTOM_HEADERS`, the variable that holds extra HTTP headers. The exception is a command to which a key or token is piped.

To reach the gateway while using a profile, she names it in one of two places: the `--base-url` flag, which overrides the API base URL, or the `base_url` setting of the profile.